A crossword-hint app is closing its Claude feature, and the developer's first idea is to strip resource blocks out of the Terraform file. In the setup for Enterprise Frontier Safeguards (EFS) on Claude Platform, the key, bucket, bucket settings and bucket policy are `prevent_destroy`, so plain `terraform destroy` is refused. Deleting a block removes that guard: the next apply destroys the resource unless `terraform state rm` was run on it first.

To end Anthropic's access, read "Stop using your bucket" in the documentation, then destroy just the seven roles and their policies, with the original region and values:

```bash
AWS_REGION=us-east-1 terraform destroy "-target=aws_iam_role.anthropic" \
  "-target=aws_iam_role.transcripts_and_review" \
  -var "bucket_name=<bucket name>" -var "organization_id=<organization id>" \
  -var "region=us-east-1"
```

Pass `user_profile_id` too if it was applied. Transcripts and review files keep expiring, while retained data stays until you delete it.